**Reading `user_profile_id` from a Safety Case file crashed with a missing key. It never did against the API. Why?**

The two formats represent "no profile" differently. A Safety Case file, written by Anthropic to a bucket in your cloud account, leaves the `user_profile_id` key out of a `transcripts` entry if there's none. Claude Platform's Safety Cases API (beta, part of the Compliance API) keeps the key and sets `transcripts[].user_profile_id` to `null`. An API `null` has two possible causes: there's no profile, or the message is more than 28 days old.

Check `status.reason` while you're fixing this. Through the API, a closed Safety Case always has one, but in a file it can be `null`.